Owner-operators frequently handle all of their business's marketing themselves, and a report in funnel jargon reads as though it was meant for another audience. Saying that more new leads arrived than last month while fewer became real opportunities conveys the same finding as a line about top-of-funnel velocity and MQL-to-SQL conversion, yet only one version gets acted on. Plain wording of this kind is what the gotchas file of the growth-pulse skill, in Anthropic's small-business plugin, asks of Claude.